A UI5 project containing `ui5.yaml` and a clean git working directory are both required before an SAPUI5 or OpenUI5 app can be modernized with the UI5 Modernization plugin from the claude.com marketplace. With those conditions met, a user who wants all five phases carried out from end to end, as opposed to a single targeted fix, runs `/modernize-ui5-app`.